**An error, then a session that is waiting on you**

Mateo's warehouse app gives an agent on Claude Managed Agents a tool that his own server runs. After a failed turn, his code marks the session as free, yet a tool call from that turn is still unanswered.

His assumption skips one outcome. A `session.error` event whose `retry_status` type is `exhausted` means the turn is dead and the session returns to idle, but it can also go idle with `requires_action` if a tool call still waits on the client. So an idle session after this error may still need something from him. A session with `async_tools` enabled may instead stay `running` with no time limit.

He can review both event types together through the Claude API's beta List Events endpoint:

```
GET /v1/sessions/{session_id}/events?types[]=session.error&types[]=session.status_idle
```